# True or false: five claims about the Anthropic Terraform provider

Decide on each claim, then read the answer. Types with `beta_` in the name call beta APIs.

**1. `subagents` sits directly inside an agent's `multiagent` argument.**
False. `multiagent` has exactly one key, a dated type name: `multiagent = { multiagent_20261001 = { ... } }`. The `subagents`, `workflows` and `advisor` settings belong inside that inner object. With this type an agent can give work to subagents, launch workflow runs and ask an advisor model.

**2. One list controls both delegation and workflows.**
False. `subagents.enabled.predefined_agents` names the agents open to delegation, while `workflows.enabled.predefined_agents` names those a workflow may use. They only share a shape, `subagents = { enabled = { predefined_agents = [...] } }`.

**3. Erasing `advisor` from the configuration turns the advisor off.**
False. The agent keeps whatever value it had. Write `advisor = { disabled = {} }`, and use the same `disabled = {}` form for `subagents` or `workflows`.

**4. On Claude Managed Agents on Amazon Bedrock, `terraform destroy` treats agents and memory differently.**
True. An `anthropic_beta_bedrock_agent` is archived for good, whereas an `anthropic_beta_bedrock_memory_store` or `anthropic_beta_bedrock_memory` is deleted. Agents and memory stores there have deletion protection, which makes the provider refuse to destroy them while it is on.

**5. `create_before_destroy` lets a forced replacement of an `anthropic_service_account` keep the same name.**
False. The new account is created before the old one is archived, and service accounts that aren't archived need distinct names, so the creation is rejected. Set a different `name` in the replacing apply.